**Scope of the Kubernetes uninstall**

Uninstalling self-hosted Claude Managed Agents from Kubernetes removes two namespaces, `cma` and `cma-server`, with all their contents. That covers Secrets, the `/workspace` volumes of sessions, and a database if one runs there. Age gives a session no protection, so copy the files you want before beginning. Two things remain afterward. A database located outside those namespaces isn't touched, and when the storage class has the reclaim policy `Retain`, the disks behind the deleted volumes persist until you delete them yourself.